**My agent submitted a form on a live site and nobody approved it. Bug?**

*Claude Managed Agents, `unrestricted` networking, default tool settings. I expected write actions to be held for review.*

That is the default behavior in Claude Managed Agents (beta). With `unrestricted` networking, the `bash` tool can send any request, so the agent can post data, submit forms, call APIs and run scripts that change data on external sites. Merely fetching a URL can also change data on some sites, so fetch-only work isn't automatically harmless.

Nothing paused the request because the agent toolset's default permission policy, the setting that governs whether tool calls need approval, is `always_allow`. Under it, `bash` commands run without approval. Consider setting the `bash` policy to `always_ask` or `auto`, or use `limited` networking with an explicit host list.